**`claudeCode.environmentVariables` for the dangerous `rm` timeout**

`claudeCode.environmentVariables` is the setting in VS Code's own user `settings.json` through which the Claude Code extension's chat panel receives `CLAUDE_CODE_DISABLE_DANGEROUS_RM_TIMEOUT`. Add this entry, then start a new conversation:

```json
{
  "claudeCode.environmentVariables": [
    { "name": "CLAUDE_CODE_DISABLE_DANGEROUS_RM_TIMEOUT", "value": "1" }
  ]
}
```

With the variable at `1`, a critical-path removal such as `rm -rf ~` is put to you in the chat panel in `bypassPermissions` mode and decided by the classifier model in `auto` mode. A Claude Code settings file is the wrong location for this variable.